The Claude desktop app supports standard enterprise deployment, using MSIX installers on Windows and PKG installers on Mac. Organizations can control version updates so as to test and approve them on their own timeline. They also get automatic SSO (single sign-on) authentication for managed devices and can pre-approve which desktop extensions, the app's locally installed add-ons, their team can access.